A museum asked Claude, in one bulk job, to write wall captions for its collection. The Go developer can tell which requests worked, but she is looking for a plain string to put in the caption database and finds a list of blocks instead.

In the Anthropic Go SDK, a successful request from the Claude Message Batches API appears as an `anthropic.MessageBatchSucceededResult`. Its `Message` field holds the response, and `Message.Content` is a list of content blocks. The text is reached by ranging over the blocks and asserting each to `anthropic.TextBlock`:

```go
switch r := result.Result.AsAny().(type) {
case anthropic.MessageBatchSucceededResult:
    for _, block := range r.Message.Content {
        if text, ok := block.AsAny().(anthropic.TextBlock); ok {
            fmt.Printf("[%s] %s\n", result.CustomID, text.Text)
        }
    }
}
```

`result` is one item from the `ResultsStreaming` stream. The `ok` check skips blocks that aren't text, `text.Text` is the caption, and `result.CustomID` identifies the artwork.